**Can a spreadsheet's "Confidential" marking be seen without connecting Microsoft?**

Editors at a book publisher mark unreleased sales forecasts as Confidential in Excel, then upload some of them to claude.ai. The publisher's developer wants a catalog showing each upload's marking and assumes this means building a Microsoft integration first.

No integration is needed. For Claude Enterprise organizations, the Compliance API can return the Microsoft Purview Information Protection sensitivity labels (MIP labels) that Word, Excel, PowerPoint, and PDF files carried when a member uploaded them to a chat or project. Anthropic reads each label from the file itself, so Microsoft Purview needs no setup. The feature is in beta, and some organizations don't get it.

The values come from inside the file, which limits how far the catalog can rely on them. Anyone able to edit the spreadsheet can change or remove its label values before uploading it.